Pressing a test button makes the operations lead at a trucking company nervous: might the check scribble over real data? The company buys fleet-maintenance software built on Claude Platform and holds its own Amazon S3 bucket for Enterprise Frontier Safeguards (EFS).

The software vendor can answer from the EFS Terraform setup file. "Test setup" and later checks use the verify role, whose policy is `anthropic-verify`. That role writes and deletes only probe objects under two prefixes:

```hcl
Sid    = "ProbeUnderVerifyPrefix"
Effect = "Allow"
Action = [
  "s3:PutObject",
  "s3:GetObject",
  "s3:GetObjectVersion",
  "s3:DeleteObject",
  "s3:DeleteObjectVersion",
]
Resource = ["${local.bucket_arn}/verify/*", "${local.bucket_arn}/safeguards-data/verify/*"]
```

It may also list versions under `verify/*` and `safeguards-data/verify/*` and read the bucket's configuration. This excerpt comes from the review-only copy of the file. For the actual setup, the trucking company runs only the file supplied by the **Connect storage** dialog box.